A postdoctoral biologist spends his weeks proposing ideas to test, refining lab procedures and analyzing biological datasets. Colleagues keep telling him an AI model could help, but he would rather watch one work on tasks like his than read a feature list.

For that, he can watch "Claude for Life Sciences: Accelerating Discovery from Hypothesis to Breakthrough," an on-demand webinar from Anthropic. It includes live demonstrations of three Claude capabilities that line up with his week: hypothesis generation (proposing ideas to test), protocol optimization (improving experimental procedures) and bioinformatics analysis (computational work on biological data). Anthropic says the webinar shows Claude's specialized life sciences capabilities in action, addressing actual challenges faced by research teams across the industry. The webinar page is https://claude.com/resources/webinars/claude-for-life-sciences.